**I'm new to this. If I let Anthropic run the sandbox for my Claude Managed Agents agent, what do I get, and do I need to set up a server?**

You don't need a server. With a cloud environment in Claude Managed Agents (beta), there is nothing for you to host or operate. Every session is given a fresh Linux container of its own, isolated and running on infrastructure that Anthropic manages. That container is the sandbox, the workspace where the agent runs commands and handles files.

Common languages, databases, and utilities come already installed in it. Two things are yours to configure: the network rules for the environment, and any additional packages you want installed beyond the preinstalled set.